**Governing and measuring Claude Code: two sides of one webinar**

The webinar "How to control costs and show ROI for Claude Code on Google Cloud" (ROI meaning return on investment) centers on one component, the Claude apps gateway. The gateway appears in two roles. It is configured on Google Cloud to govern spend and access, and it produces data, which the webinar then shows how to turn into a business case able to hold up under scrutiny. Several of the webinar's topics can be sorted by those two roles.

| | Governing | Measuring |
|---|---|---|
| Aim | Control AI costs and access | Gauge AI adoption across the organization |
| Items the webinar names | Spend caps by user, team and organization; model access rules enforced centrally | Active developers; session counts; how teams are using skills and plugins |

On the governing side, the webinar presents these items as best practices for controlling AI costs. A spend cap is a limit on spending, and caps are covered for an individual user, for a team and for the organization as a whole. Rules about access to models are enforced from a central point.

The measuring side looks at uptake. Counts of active developers and of sessions are among its measures, along with the use that teams are making of skills and plugins.

A further topic touches both columns. The webinar covers how to keep cost data and access data accurate at the level of the infrastructure, so that the figures an organization reports match what is actually happening in the sessions of every developer.